Step 2 of the trade-study-report skill in Claude for Manufacturing ingests analysis results. Each result is mapped to its criterion and its option, and the source document is cited for every score. When the input is a variant manifest from the design-space-explore skill, scores are read from each variant's `properties` and `analysis_results`. The skill never re-derives a number the manifest already computed and never re-runs an analysis it does not perform.